**An added MCP server that failed because of policy**

An MCP server that sits in `added` and shows as `failed` in `mcpServerStatus()` looks like a connection problem, but in the TypeScript Agent SDK the cause can be a policy refusal. The `errors` text from `setMcpServers()` tells the two apart. In the policy case, the next step is to have an administrator identify the policy responsible. The message for this situation reads `Blocked by enterprise managed policy`.

```typescript
function refusedByPolicy(result: McpSetServersResult) {
  return Object.values(result.errors).some((text) =>
    text.startsWith("Blocked by enterprise")
  );
}
```